# Exit codes of Claude Code hooks

A hook in Claude Code is a user-defined handler, such as a shell command, that runs automatically at a point in the session lifecycle. When the run ends, Claude Code looks at the exit code to decide whether the triggering action, for instance a tool call or a prompt, continues. Three outcomes are possible.

**Success (exit 0).** Claude Code applies whatever JSON output fields the hook printed, and the action proceeds unless those fields deny or block it. Hooks that start a background process are an exception to this rule. A hook that steers Claude Code through printed JSON is meant to exit 0.

**Blocking error (exit 2).** On events that can block, Claude Code stops the action. Take `PreToolUse`, the event that fires before a tool call. If stdout is empty, holds plain text, or holds JSON that can't be parsed or fails schema validation, exit 2 blocks the call anyway, and the text on stderr serves as the reason.

**Non-blocking error (anything else).** This covers a code such as 1 with plain-text or empty stdout, and it also covers other failures, such as a hook that never starts. The action goes ahead, except for hooks whose failure blocks the action, such as one whose `onFailure` field is `"block"`. When a `PreToolUse` hook fails and the call still runs, the terminal transcript shows a `<hook name> hook failed` notice.

The exit code is read together with stdout, so what a hook prints can change the outcome, and a few events follow rules of their own.